Text written for Claude at a narrower settings level in Slack does not replace text written at a broader one. Each level that has text contributes it, and the pieces are joined in order starting from the broadest. This differs from settings such as `model` or `enabled`, where the nearest level decides. The additive setting is `settings.instructions`, read through the Anthropic Terraform provider's `anthropic_beta_claude_tag_slack_workspace` data source.

```hcl
output "joined_text" {
  value = data.anthropic_beta_claude_tag_slack_workspace.main.settings.instructions
}
```